**Replacing a hand-kept tally of skill usage**

Marcus leads a mobile team and keeps a spreadsheet where he guesses how often each of his Claude Code skills (`SKILL.md` instruction files) gets used. He wants real numbers before he prunes any of them.

Claude Code has a command for this. `/skill-doctor` shows what each skill costs in context and how often it is used, so Marcus can decide which ones to turn off.

```text
/skill-doctor
```

Where the report appears depends on how Claude Code is running. In an interactive session, it opens in the **Stats** tab of the `/plugin` manager. In non-interactive mode, started with the `-p` flag, Claude Code prints the report as text.

The command requires Claude Code v2.1.252 or later. It isn't available in sessions that skip feature-flag fetching, and it doesn't produce the report over Remote Control from a phone or browser.